**Q: I'm new to building for Claude. What actually goes into a "plugin," and do I need every piece before I can ship one?**

You don't need every piece. A Claude plugin is the package developers build for people who use Claude, and it can hold any mix of these parts:

- an MCP connector, which gives Claude access to your product
- skills, which teach Claude your workflows
- commands
- agents
- interactive UI on the connector

Any combination is valid. A plugin that contains nothing but a connector counts as complete, and so does one made up only of skills. Pick the parts your product calls for and leave out the rest.